**`disableFeatureDiscovery`**

`disableFeatureDiscovery` is a configuration key for Claude Desktop on third-party platforms (3P). In version 20.10192.0 or later, setting it to `true` skips the question that asks new users what kind of work they do, and skips the guided setup in which Claude shows the organization's plugins and connectors. It also hides the app's announcements of new features.

```json
{
  "disableFeatureDiscovery": true
}
```

Entering `/setup-claude` in the message box still lets a user start the guided setup.